Priya runs unattended refactoring jobs inside a throwaway container. After a teammate changed the launch script, Claude Code stopped starting the job and printed this:

```text
Error: bypassPermissions not supported in restricted mode
```

The script now combined two things that Claude Code won't run together. `bypassPermissions` is the permission mode that skips most prompts and safety checks, and Claude Code refuses it in any session started with `--restricted`, a flag that requires v2.1.248 or later.

Priya has two ways out. To stay in restricted mode, she removes the flag or setting that enables bypass, such as `--dangerously-skip-permissions`. To keep `bypassPermissions`, she starts without `--restricted` or `CLAUDE_CODE_RESTRICTED`:

```bash
claude --permission-mode bypassPermissions
```

That mode belongs only in isolated environments, such as containers or VMs without internet access.